**Q: I saw something called AppScreens in the Claude marketplace. What is it for?**

AppScreens is a plugin listed in the Claude marketplace for creating editable App Store and Google Play screenshots from real app captures, meaning images taken from your actual app. Its listing names six areas of that work: templates, benefit-led copy, visual iteration, localization, validated exports and approved store uploads. In practice, the listed scope runs from laying out and writing the screenshots, through revising and localizing them, to exporting them and uploading them to the stores once approved. Both the App Store and Google Play are covered, and the screenshots the plugin produces are editable.